A "no" against a claim element in a literal infringement chart does not end the inquiry. After the literal chart is complete, each such element gets a second look to see whether an equivalents read is plausible, through insubstantial differences or function-way-result. Prosecution history estoppel and claim vitiation commonly bar that read, and a triage does not decide them, so the notes are marked as needing an attorney's judgment. Anthropic's ip-legal plugin prescribes this doctrine of equivalents pass in its freedom-to-operate skill, `fto-triage`.